Four model families, eleven models in total, can work with live webpages through `browser_toolset_20260801` on one AWS offering. The Fable family contributes Claude Fable 5.2, 5.1, and 5. Opus contributes Claude Opus 5.6, 5.5, 5, and 4.8, Sonnet contributes Claude Sonnet 5.6, 5.5, and 5, and Haiku contributes Claude Haiku 5.5. These models make up the Messages API support for the browser use tool on Claude Platform on AWS.